A data analyst opens Claude Code on the laptop she always uses, signed in with her usual work login. Her organization is under HIPAA, and she asks what applies in the gap before the organization's status has been reported to the new session.

Claude Code's built-in `hipaa-default` mod covers that gap when the machine has a record. The mod is a hooks-based plugin that holds calls from mods and settings hooks to what an administrator blocked or denied, and it is seated once the session knows the organization is under HIPAA. Until the organization's answer comes, this machine's record of the same login under HIPAA counts as knowing, so the record seats the mod. The record has to be for the same login. Once seated that way, `hipaa-default` stays until that login's own answer comes without the HIPAA mark.